# Troubleshooting: Claude Code doesn't finish starting in VS Code

**Symptom.** A conversation in the Claude Code VS Code extension shows:

```text
Claude Code didn’t finish starting in time. The logs show how far it got. Slow plugins, MCP servers, hooks, disks, or network can cause this.
```

Extension versions v2.1.304 through v2.1.335 opened this message with `Claude Code did not finish starting`. The same failure has other wording on the extension's sign-in screen and in its output logs, as well as in Agent SDK applications. There it begins `Subprocess initialization did not complete within`, gives the time limit, and then states what Claude Code reported.

**Cause.** The extension launched a Claude Code process, didn't receive its ready signal in time, and stopped it. The message lists the candidates: plugins, MCP servers, hooks, disks, and network.

**Fix.**

1. Retry by sending a message. When the error came up during sign-in, choose the sign-in method again instead.
2. Find out how far startup progressed. Click **Show logs** beneath the error in the conversation, or open the Command Palette and run **Claude Code: Show Logs**. Before extension v2.1.334, click **View output logs** under the error.
3. Read what the message says about hooks. If SessionStart or Setup hooks hadn't finished, check how long yours run. You can then speed up the slow hook, reduce its `timeout` field if it's a non-async hook, or remove it.
4. When you report the problem at https://github.com/anthropics/claude-code/issues, attach the log entries surrounding the `Subprocess initialization` line.